**The top-level `system` field in OpenAI SDK requests to Claude**

The top-level `system` field is where every system message and developer message ends up when an official OpenAI SDK calls Claude. The Claude API's OpenAI SDK compatibility layer hoists these messages out of the conversation, wherever they appear, and concatenates them into that field. Their original position is not kept. Adding system instructions partway through a conversation calls for mid-conversation system messages in the native Claude API.